**How to review roles and their history with the Compliance API**

Role-based access control (RBAC) in a Claude Enterprise organization can be examined as it stands today or as it changed over time. The Compliance API answers those two questions in different places.

Begin with the roles defined on the organization. This call, like Get Compliance Role for a single ID, needs a Compliance Access Key with `read:compliance_org_data`:

```bash
curl --fail-with-body -sS \
  "https://api.anthropic.com/v1/compliance/organizations/91012d09-e48b-438e-a489-1bebfd8fa6f9/roles" \
  -H "x-api-key: $ANTHROPIC_COMPLIANCE_ACCESS_KEY" \
  -H "anthropic-version: 2026-10-21"
```

List Compliance Roles returns records such as this one, and it pages with the `limit` and `page` parameters familiar from the organization users endpoint:

```json
{
  "id": "rbac_role_01N2pQrS8tUvWxYz5AbCdEfGh",
  "name": "Compliance Reviewer",
  "description": "Read-only access to chat and project content for legal review.",
  "created_at": "2025-06-01T10:00:00Z",
  "updated_at": "2025-06-15T14:30:00Z"
}
```

Next, ask what a role allows right now. List Compliance Role Permissions reports the permissions currently granted to it.

To learn which groups hold the role, search group records (IDs begin with `rbac_group_`) for the role's ID in their `roles` arrays. Note each group's `source_type` along the way. The value `direct` marks a group created manually through claude.ai, and `scim` marks one synced from an external identity provider using SCIM, the System for Cross-domain Identity Management.

Past changes come from the Activity Feed. Filter it on RBAC activity types, for example `rbac_role_assigned` and `rbac_role_permission_added`, to audit earlier role assignments and permission changes.